Cards and prompts in Claude on Android are how Claude offers its Android app features, such as drafting a message or adding a calendar event. When Claude determines that one of these features would be helpful, it automatically offers to help, and a card or prompt appears within the conversation. The user reviews what is shown there and takes the action with Claude's help.